**Why the copied functions complain about missing names**

Dmitri, a student, copies a workflow function out of a Claude Cookbook notebook into an empty Python file, and the names it calls are not defined anywhere in his file.

The functions in the "Basic workflows" notebook (Anthropic, December 19, 2024) rely on the imports at its top:

```python
from concurrent.futures import ThreadPoolExecutor

from util import extract_xml, llm_call
```

`ThreadPoolExecutor` runs calls concurrently in the parallelization function. The other two are helpers from a module named `util`. `llm_call` takes a prompt and makes each LLM call, and `extract_xml` takes a response and a tag name and pulls out that XML tag's content:

```python
route_response = llm_call(selector_prompt)
reasoning = extract_xml(route_response, "reasoning")
```

Dmitri needs these imports, and `util` has to be importable. The code demonstrates core concepts and is not meant for production.